To learn how many declined requests were never answered by a second model, a Claude API team needs two numbers: how many responses were refused by a safety classifier, and how many were served by a fallback model. Existing error metrics supply neither, because a declined request returns HTTP 200 and stays out of error rates. Logging both events and alerting when the totals diverge is the best practice called counting refusals separately. Each refusal can be recognized by `stop_reason: "refusal"`.